**Starting with tools already in place**

A team may prefer to begin with tools that are already provided and let Claude decide how to use them over the course of a session. On Claude Platform, that arrangement of a built-in toolset and autonomous use inside a session is what Claude Managed Agents offers. If the team later needs Claude to reach one of its own functions, it adds a custom tool through the procedure specific to Managed Agents.